**Q: I approved a custom tool call, reconnected to my Claude Managed Agents session, and it still says `ask`. Did the approval get lost? Should I resend it?**

Seeing `ask` doesn't mean the approval was lost. A custom tool call that you already approved keeps showing `ask` as its `evaluated_permission` after a reconnect, so that field can't tell you whether you answered.

Check the session's events for your own `user.tool_confirmation` for that call. When reading with `events.list()`, count the confirmation only if it has a `processed_at`. If you find one, send only the call's `user.custom_tool_result`, with no second confirmation. Skip the call entirely if its thread has terminated or it already shows a result that your client didn't send.